**Seeing how Claude judged a tool's output**

A tool can return data that only partly answers the question, and a developer may want to see whether Claude noticed. In a Claude Cookbook run, Claude Sonnet 5.5 warned the user that the London weather figure was a current reading and did not predict the following evening. The same judgment was visible earlier in the response, in the reasoning produced after the tool result came back. That readable reasoning is summarized thinking, which adaptive thinking returns when the request includes `"display": "summarized"` in its `thinking` parameter.